A solo developer is adding memory stores to a recipe-planning assistant built on Claude Managed Agents, the beta feature for running agents in sessions. He knows that this part of the API has its own opt-in value, and he is about to define a constant and thread it through each call by hand.

He can drop the constant. When he uses the Anthropic SDK, every call under `client.beta.memory_stores.*` automatically carries the beta header `agent-memory-2026-07-22`, which is the header that enables Memory Stores. The SDK picks the header by method group: session calls under `client.beta.sessions.*` get `managed-agents-2026-04-01`, and memory store calls get `agent-memory-2026-07-22`.

The thing to avoid is adding `managed-agents-2026-04-01` to a memory store call himself. The request would then carry both headers, and a memory store request with both returns a 400.